An app that creates, reads, changes and removes events on a Zoom calendar meets a different OAuth scope for each step. Inserting a new event maps to `calendar:write:event`, fetching one event to `calendar:read:event`, and listing a calendar's events to `calendar:read:list_events`. Updating maps to `calendar:update:event` and deleting to `calendar:delete:event`. All five have an `:admin` variant beside them, such as `calendar:delete:event:admin`. These Zoom Calendar mappings are given in the Zoom plugin's granular scopes reference, `granular-scopes.md`, in Anthropic's knowledge-work-plugins repository.